A request to the Claude API can be stopped at different points on permission grounds. The operation may be off limits to the credential's organization or workspace. The model may be one that the organization can normally use, while a requirement such as identity verification or a region restriction blocks this particular request. Least often, the API's access check lets the request through and the model server refuses it. All three outcomes share one status, 403 Forbidden, with the error type `permission_error`.